# A Walkthrough of Headstart's Claude Workflow

Headstart is an AI-native software development company whose use of Claude is described in an Anthropic customer case study. Its working method can be followed through five choices.

1. **Choosing the model.** Headstart keeps several AI models in use and defaults to Claude for most coding tasks. It went all-in on Claude once Claude 3.5 Sonnet was released, attracted by performance and user experience.

2. **Choosing the interface.** Co-founder Nicole Hedley works in Claude's native interface even though AI-integrated code editors are available to her. "I much prefer Anthropic's UX. I think it's great," she said. She values handling individual files, easy copy-paste and Claude's responsiveness, and she finds the interface easier and faster than a code editor.

3. **Working with whole codebases.** The team uses Claude's projects feature to work with entire codebases. Headstart's enterprise clients in industries like healthcare and financial services treat data privacy as paramount, and the case study says the team maintains the security those clients require.

4. **Supplying context directly.** Headstart once relied on RAG (retrieval-augmented generation), which retrieves selected material for a model. When Claude's 200K context window was released, Hedley said, the team "ripped out the entire RAG and just put it in the context window instead and it went from 60 percent accuracy to 98." The context window is the content a model can consider at one time.

5. **Building from screenshots.** Hedley gave an example of rapid application development with Claude: "I built an entire iPhone app for a client on Friday just using screenshots."